The account advisor is an AI assistant found in Claude Enterprise organization settings. Admins can ask it questions about their own setup, provided their organization has it. It is the place for questions particular to one company's configuration, while step-by-step setup mechanics are covered in help center articles, which the lessons of Claude Academy's Claude Enterprise deployment course link to.